**Finding a replacement before access ends**

To have a suitable alternative chosen before a favorite Claude model is retired, a user should not wait for the retirement itself. Anthropic's advice is to start trying newer Claude models at the earliest opportunity. For example, a writer who drafts stories with one model can begin testing newer models on that work right away. The signal to start this early experimentation is the deprecation announcement for the model in use.